A ferry operator's timetable assistant is moving to a new configuration, and the ops engineer wants the old one gone tonight. Several conversations started on it are still in progress.

In Claude Managed Agents, sessions are created against an environment, and the Ruby SDK offers two ways to retire one, both under the beta namespace `client.beta.environments`. Deleting works only when no session references the environment, so it is ruled out while those conversations exist. Archiving fits tonight's situation: the environment becomes read-only, and its existing sessions keep running.

```ruby
# Sessions still point at it: archive
client.beta.environments.archive(environment.id)

# No session references it: delete
client.beta.environments.delete(environment.id)
```

The engineer archives the ferry environment and keeps `delete` for environments that no session refers to.